Take a multistep refactor. The executor model locates the relevant files, then consults the advisor model before settling on an approach or editing anything, and consults at least once more before announcing it is done. Compare a short reactive task, where the tool output just read dictates the next action: there the executor need not keep calling. This schedule comes from the Haiku coding block, which Anthropic supplies for Claude Haiku 4.5 on predominantly coding workloads with the Claude API's advisor tool (beta).